Midway through a long afternoon of Agent Battle, the Minecraft workshop on Claude Managed Agents in anthropics/cwc-workshops, a participant calls the helper over. Her bot showed "bot offline" for a few seconds during a run and then came back without anyone touching it. The event server is hosted on Google Cloud Run.

One known behaviour fits. Each bot holds an outbound WebSocket connection to the event server, and the cloud agent reaches the bot through it. According to the event server's README, WebSocket connections on Cloud Run are capped at 60 minutes. When a connection hits the cap, the bot reconnects automatically. If that lands mid-run, the visible effect is a few seconds of "bot offline".

The helper can tell her that in this case no manual reconnection is needed.